**Finding the skill file with a broken header**

Yusuf's accounting-software team keeps a dozen custom skills in the repository's `.claude/skills` folder, with no plugin wrapped around them. He suspects that someone's edit broke the header of one file, and he has been opening them one by one to hunt for a stray character.

The `claude plugin validate` command does this check. Claude Code 2.1.233 (August 14, 2026) improved it to check a bare `.claude/skills` directory and report SKILL.md files whose frontmatter fails to parse. Frontmatter is the header block at the top of each SKILL.md file.

```bash
claude plugin validate
```

Despite the word "plugin" in the command, Yusuf's bare skills directory is covered on 2.1.233 or later. He fixes the frontmatter of each file that the command reports.